`web_fetch`, `web_search` and MCP servers execute on Anthropic's side when Claude Managed Agents uses a self-hosted NVIDIA OpenShell sandbox. Their traffic never passes through the sandbox, and `policy.yaml`, the file that tells OpenShell what the sandbox may access, has no authority over them. For this reason the agent file in the OpenShell quickstart (in `anthropics/claude-quickstarts`) switches off the two web tools, `web_fetch` and `web_search`.